The plugin cache is where Claude Code puts a copy of a plugin for users who install it from a marketplace hosted in a git repository or at a URL. A marketplace is a catalog of plugins defined by `.claude-plugin/marketplace.json`. A marketplace added from a local directory behaves differently for plugins with a relative-path `source`: Claude Code reads those plugin files directly from the directory.